Reviewing today's tool list from an MCP server tells you nothing about tools it may add next month. Claude Managed Agents (beta) handles this with two layers. Known tools get a policy one by one: `auto` in general, or `always_ask` for a data-changing tool whose effects outside the sandbox are irreversible. Any tool you did not name falls back to a toolset-wide policy that should hold calls for approval. The per-tool layer is `configs`, and the fallback is `always_ask` in `default_config`.